**Claude as a teacher**

Claude can be asked to teach a person something new, and the subjects vary widely. Anthropic's examples include how to make Pasta Carbonara, how to use a new library in Python, 20th century Uruguayan history, and how to ride a pogo stick. Those four requests cover cooking, programming, history, and a physical skill.